**What comes first in the course?**

*Total beginner here! I'm about to open "AI Capabilities and Limitations" on Claude Academy and I'm a bit nervous it throws you straight into technical stuff. What's at the very start?*

The course begins with a section called "Getting started", which holds three lessons. First is "Intro to AI Capabilities and Limitations", next is "What We Mean by AI", and the third is "How AI Gets Its Character". The four core topic sections only follow after those, starting with Next Token Prediction and continuing to Knowledge, Working Memory and Steerability. If you take the lessons in the listed order, you meet all three opening lessons before any core topic.